**List Compliance Roles and Get Compliance Role**

List Compliance Roles is the Claude Compliance API endpoint at `GET /v1/compliance/organizations/{org_uuid}/roles`. It returns a paginated list of the roles defined on one organization, with fields including `id` (such as `rbac_role_...`), `name`, `description`, `created_at` and `updated_at`. Get Compliance Role returns a single role by ID. Each requires the `read:compliance_org_data` scope, and the list takes the same `limit` and `page` parameters as the organization users endpoint.

```bash
curl --fail-with-body -sS \
  "https://api.anthropic.com/v1/compliance/organizations/91012d09-e48b-438e-a489-1bebfd8fa6f9/roles" \
  -H "x-api-key: $ANTHROPIC_COMPLIANCE_ACCESS_KEY" \
  -H "anthropic-version: 2026-10-21"
```